The `failure-modes.md` file of Anthropic's clinical-note-extract skill classes three of its eight failure modes as silent: batched-document recall collapse (1), silent output truncation (6) and unit/value confusion on numerics (7). Silent means the output carries no signal that anything went wrong. The file concludes that the guard for these has to be structural rather than a post-hoc check, and it names three such guards: one note, an explicit completeness count and a range flag.